Before launch, a tester for a birdwatching app tries to corrupt the species reference that its agent consults. The reference is a memory store attached with `read_only` access to a Claude Managed Agents (beta) session in a self-hosted sandbox.

He meets three barriers. When he asks the agent to fix an entry, the `write` and `edit` tools of the worker (the process that runs tool calls) refuse to write under the store's directory. Nothing from that directory gets uploaded by the worker. A write request sent to the memory store endpoints with the session's `secret`, the per-session credential named `Secret` in C# and Go, is rejected.

His fourth attempt succeeds locally: a command run through the `bash` tool alters the file in the sandbox. The three barriers protect the hosted store and do not cover local changes made by other routes.